**Sign-in time limits by flow**

The Entra ID sign-in time limit in Claude Desktop on 3P with Microsoft Foundry applies to each attempt and depends on the flow. The device-code and broker flows allow five minutes, and the browser flow allows ten minutes. An attempt that the user doesn't finish within the limit fails. The user can then click **Sign in with Microsoft** to start again.